If a secrets tool fills the Kubernetes Secret for your Claude Enterprise MCP tunnel on Helm, replacing the connect token does not call for a new Secret. Let the tool update the existing one, and verify that the new token is in it. The tunnel client reads its token at startup, so the pods then need a restart, which is finished once the old pods are gone and the new ones are all Ready. Trigger that restart by applying a new value, any new value, for `tunnel.tokenVersion`.